A marketing-copy tool wants to rename itself the day before a sign-up campaign. Its customers pay for Claude usage through a live Linked billing app (Claude Platform OAuth, beta), and the organization isn't on invoiced billing, so the rename would collide with the campaign.

Editing a live app's name, logo, homepage or redirect URIs restricts new connections to test users, the people named on the app's **Test users** list, until Anthropic approves the change. New customers arriving from the campaign couldn't link unless on that list. A rejection doesn't lift the restriction either; it stays in force. The team should make the rename well apart from the campaign.

Two kinds of edit avoid this. Changing the app's permissions or its client authentication starts no review. For an organization with invoiced billing, no change starts one.